**Our Medicare rules seem to depend on which region we bill in. Can Claude's CMS Coverage connector look up the regional policies, or only the national ones?**

It does both. Regional Medicare Part B policies are called Local Coverage Determinations (LCDs), and they come from Medicare Administrative Contractors (MACs). Three local coverage tools in the connector deal with this level.

`search_lcds` finds the regional coverage policies by MAC. `search_proposed_lcds` looks for pending policy changes, which helps if you want to review an LCD that is still a proposal. `search_articles` returns detailed billing and coding guidance, including CPT/HCPCS codes and ICD-10 requirements. A prompt like "Are there any proposed LCDs for laboratory testing that I should review?" is the kind of question these tools answer.